**I assumed Claude's task budgets only work on Opus models. We run Sonnet and Haiku for cheaper agents, so are we out of luck?**

No, support extends beyond Opus. Task budgets, the beta feature (header `task-budgets-2026-03-13`) that gives Claude an advisory token allowance for an agentic loop, work with these model IDs:

- Fable: `claude-fable-5-2`, `claude-fable-5-1`, `claude-fable-5`
- Mythos: `claude-mythos-5-2`, `claude-mythos-5-1`, `claude-mythos-5`, `claude-mythos-preview`
- Opus: `claude-opus-5-6`, `claude-opus-5-5`, `claude-opus-5`, `claude-opus-4-8`, `claude-opus-4-7`
- Sonnet: `claude-sonnet-5-6`, `claude-sonnet-5-5`
- Haiku: `claude-haiku-5-5`

Check your exact IDs against that list. For Sonnet, the supported versions are `claude-sonnet-5-6` and `claude-sonnet-5-5`, and for Haiku it is `claude-haiku-5-5`.